Broken settings can make Claude Code pause its retention cleanup sweep on a machine. The remedy is to run `/status` there and correct any settings error it lists, which lets a later session run the sweep. Two cases call for this. If a settings source is unreadable or unparseable, `cleanupPeriodDays` or `desktopSessionCleanupPeriodDays` may have a hidden value, and the `claude_code.retention_sweep` OpenTelemetry event (v2.1.227 or later) shows `skip_reason` `"settings_unknowable"`. If validation fails and either key is explicitly set, falling back to the default could remove or retain files contrary to it, and the reason shown is `"settings_invalid_key_set"`.